A market-research tool sells reports at a fixed price, so its developer wants Claude to wrap up neatly and also needs a firm stop on runaway generation.

Two Messages API settings cover this together. A task budget (`task_budget`, beta) is an advisory token target for the whole agentic loop that Claude Opus 5.6 paces against. It is not enforced. The enforced limit on output tokens remains `max_tokens`, which truncates the response with `stop_reason: "max_tokens"` when reached. For a hard cap on cost or latency, set both, as in this Python request:

```python
client = anthropic.Anthropic()

with client.beta.messages.stream(
    model="claude-opus-5-6",
    max_tokens=16000,
    output_config={"task_budget": {"type": "tokens", "total": 64000}},
    messages=[{"role": "user", "content": "Write a market report on e-bikes."}],
    betas=["task-budgets-2026-03-13"],
) as stream:
    response = stream.get_final_message()
```

Here `task_budget` is the target and `max_tokens` is the absolute ceiling on that request.